Unified Claude is one experience for chat and Cowork, offered to organizations on Claude Enterprise. Anthropic's Claude changelog announced that it had become generally available to those organizations after a public beta. The entry, titled "Unified Claude is now generally available," is filed under the product Claude, the department "IT and admins" and the account type Enterprise.